An event history with an intact beginning, a missing middle, and a fresh continuation is what an organization gets after a period with Anthropic's Compliance API disabled. The older events remain because disabling deletes nothing that was already recorded. The middle is empty for good, since that activity went unrecorded. The continuation starts exactly when the API is switched back on. This behavior belongs to the Activity Feed, served at `GET /v1/compliance/activities`.